A charity's communications officer wants to see what a video will cost, and have a chance to change it, before anything is charged. The QuickDesign skill in the anthropics/claude-plugins-community repository tells Claude to always show the duration and cost math in its plan summary: word count, total seconds, number of segments, and seconds and credits for each segment. Its template reads:

> "Script: 47 words → ~24s total speech → 2 segments. Seg 1: 24 words / 12s (480cr). Seg 2: 23 words / 12s (480cr). Total Seedance: 960cr. OK to proceed, or want to adjust duration / pacing?"

Here `cr` means credits. The purpose is to let the user override the plan before any credit is spent. The officer could reply `"do it as 3 shorter segments"` or `"pad each to 15s"`.